A generated Word file can end up with a broken table of contents when its heading paragraphs carry a custom style. The resume-generator demo in Anthropic's claude-agent-sdk-demos repository warns about this in its `docx-js.md` tutorial for the `docx` library, contrasting a wrong heading with a correct one:

```javascript
// Wrong
new Paragraph({ heading: HeadingLevel.HEADING_1, style: "customHeader", children: [new TextRun("Title")] })
// Correct
new Paragraph({ heading: HeadingLevel.HEADING_1, children: [new TextRun("Title")] })
```

Once the headings rely on `HeadingLevel` alone, the contents list itself comes from the `TableOfContents` class:

```javascript
new TableOfContents("Table of Contents", { hyperlink: true, headingStyleRange: "1-3" })
```